**When Claude Code needs additional directories**

Additional directory access in Claude Code, granted through the `additionalDirectories` setting or the `--add-dir` flag, is meant for two situations: a session started from a subdirectory, and a task that spans multiple checkouts. One mechanism serves both, so a sibling package and a separately checked-out repository are added the same way. A session launched at the repository root of a single large tree is the exception, since Claude already has access to every file there and no grant is required.